An industry reporter has heard many AI announcements that turned out to be small trials, so she asks how many people at DXC Technology actually work with its Claude-based tools. Anthropic's case study on DXC gives a range rather than an exact count. DXC's insurance business has 14,000 employees, and thousands of them were using the Claude-powered capabilities at the time of the case study. Her follow-up question is who makes these tools and with what. According to the case study, DXC's field development engineers build the capabilities with Claude Code. The capabilities run in Assure, the orchestration platform that DXC created on the Claude Platform, and "production over pilots" was one of the criteria DXC set before picking a model.